**Specialized Access product: any review needed, or just the listed controls?**

A review is required. The Anthropic Cyber Defender Program Requirements, which govern organizations approved to offer managed services or constrained products through the Cyber Verification Program, call for a formal review for productizing with Specialized Access capability whenever a Constrained Offering makes a Program Model available at the Specialized Access tier. The published controls may not be the complete list for your product. Anthropic can send added requirements in writing, and your organization, as the Customer, must satisfy and maintain them. Because Specialized Access sits above the Defense Access tier, the product is classed as an Offensive Constrained Offering, and Anthropic supplies those product-dependent requirements before issuing the Offering Approval.